# Questions About Platforms and Models for Managed Agents Webhooks

Webhooks in Claude Managed Agents are notifications sent to a developer's HTTPS endpoint when a major state change occurs, such as a session going idle or terminating. The answers below cover where the feature runs and in what status.

**Which platforms offer it?**
Two are listed: the Claude API and Claude Platform on AWS. For both, the one API shown as supporting webhooks is Managed Agents.

**Is the AWS offering narrower than the Claude API offering?**
The listed support is identical. Claude Platform on AWS shows the Managed Agents API, beta status and all models, exactly as the Claude API does.

| Platform | API | Status | Models |
| --- | --- | --- | --- |
| Claude API | Managed Agents | Beta | All models |
| Claude Platform on AWS | Managed Agents | Beta | All models |

**Would switching an agent from `claude-haiku-5-5` to `claude-opus-5-5` move webhooks out of beta?**
No. Webhooks are in beta on every model, so the choice between those two, or any other supported model such as `claude-sonnet-5-5`, leaves the status unchanged.

**Which beta header is required?**
The required value is `managed-agents-2026-04-01`, the Managed Agents beta header.

**Is there a second header just for webhooks?**
None is listed. A developer looking for a webhook-specific value will find only `managed-agents-2026-04-01` among the required beta headers for this feature.